Priya runs IT for a logistics company. She had heard about a way to let staff reach their work apps from Claude without each person signing in, and she wanted to know whether it had been fully released and whether her company's plan could use it.

The feature is Claude auto-connect. Once an admin turns it on, members with a matching account connect to supported apps on first use, with no sign-in screen. Anthropic announced in the Claude changelog that auto-connect became generally available on eligible Team and Enterprise plans. The entry is aimed at IT and admins, so it is addressed to people in Priya's role.

The announcement carries two conditions for her to check. Her organization has to be on an eligible Team or Enterprise plan, and the feature covers supported apps only.